A CTO keeps getting asked by the finance team to steer AI toward the cheapest jobs so the bill stays small. He suspects that this misses the point and looks for evidence on how other companies choose.

Anthropic's 2025 Economic Index found that the most expensive tasks had the highest usage rates. Businesses were deploying where model capabilities were strong and where automation created real economic value, even when those tasks cost more. The 2026 State of AI Agents Report sums this up as capability mattering more than cost. It says the finding suggests that technical decision makers should focus their return-on-investment (ROI) calculation on business outcomes, not token costs. In the CTO's case, that means judging each candidate task by the result it produces for the business.